Before reusing a Claude Platform workspace to offer Enterprise Frontier Safeguards (EFS) to customers, ask three questions. Is it linked to a single customer? Then the separate rules for linked workspaces apply. Is it on Legacy zero data retention (Legacy ZDR)? EFS is unavailable there, so make a new workspace. Is it the Default Workspace? That one is excluded too. If all three answers are no, the standard steps for enabling EFS on an existing workspace work.